`/claude-api` is a Claude Code command that can migrate a project's code to a newer Claude model. The developer types it in Claude Code, followed by a plain-language instruction that says which model to target. This example asks for the newest model in the Claude Opus line:

```text
/claude-api migrate this project to the latest Claude Opus model
```

With Claude in Amazon Bedrock (`bedrock-mantle`), Claude Code should be on its latest version, which `claude update` installs.